Manual provisioning is the way to install Anthropic's MCP tunnel Helm chart without programmatic access to the Tunnels API. It always begins with a tunnel created in the Claude Console, from which you need the tunnel ID, tunnel token and tunnel domain. You generate a certificate authority (CA) and server certificate with `openssl` 1.1.1 or later, register the CA in the Console, and give the credentials to the cluster as Secrets. MCP tunnels on Claude Platform are in research preview.